**Q: What do I need to know about our setup to tell which zero data retention deal applies to Claude Code?**

Find out how your developers access Claude Code, since that determines the offering. Zero data retention (ZDR) for Claude Code comes in two separate forms:

1. **Pay-as-you-go API keys from a Commercial organization.** Use is covered when that organization has a Legacy ZDR arrangement for the Claude API. Without such an arrangement, the API keys bring no ZDR coverage.
2. **Claude Enterprise.** Use falls under a distinct offering, ZDR for Claude Code on Claude Enterprise, which applies when Anthropic has enabled it for the organization.

If metrics logging is on in Claude Code, productivity data such as usage statistics is exempt from ZDR and may be retained.